**Q: How can my hook script tell which directory Claude is actually working in right now?**

Read the `cwd` field from the hook's input JSON, the event context that Claude Code passes to the hook (on stdin for command hooks, as the POST body for HTTP hooks). That field follows Claude around. After Claude enters a worktree, `cwd` is the worktree root, and after Claude runs `cd`, it is the new directory.

`${CLAUDE_PROJECT_DIR}` is not the right tool for this question. It refers to the directory the session started in and stays there when Claude enters a worktree mid-session, which makes it useful for locating your scripts rather than for tracking Claude's location.